**Which optional tool properties work on the wait tool?**

I've built plenty of Messages API agents, and I normally set `defer_loading` on rarely used tools and `cache_control` on the last one in the array. Now that I'm adopting async tools (Claude Opus 4.8 and newer), the wait entry sits last. Can it take both?

**Answer:** It can take only one of them. The wait tool, type `wait_20261101`, accepts an optional `cache_control`, just as any tool does. It accepts none of the other optional tool properties, such as `defer_loading`, `strict`, `allowed_callers` and `eager_input_streaming`, and the API returns a 400 error if any of them appears on that entry. Besides `type`, `name` and `cache_control`, the entry has its own optional `max_wait_seconds`, which is the longest that one wait can last.